Prompt evaluation, the automated testing of prompts for Claude, gives a developer three capabilities:

- Testing a prompt against expected answers
- Comparing different versions of the same prompt
- Reviewing outputs for errors

Each of these contributes to an objective picture of whether the prompt is effective, in place of a guess about how well it works.